**Troubleshooting the Compliance API local session endpoints**

These entries cover the list, retrieve, and messages endpoints under `/v1/compliance/apps/sessions/local`, which return Claude Enterprise sessions that ran on users' machines.

**The list request returns 400 Bad Request.** Check the time range. When both a lower bound (`created_at.gte` or `created_at.gt`) and an upper bound (`created_at.lt` or `created_at.lte`) are present, the upper one has to be later. The two may be equal only in the `gte` and `lte` combination. Every timestamp must also be RFC 3339 with a UTC offset.

**All three endpoints return 404 with `Local sessions are not available.`** Local sessions are not available to your parent organization.

**Requests return 503.** Session listings or captured content are temporarily unavailable.

**Only the messages endpoint returns 503 Service Unavailable.** If your organization uses customer-managed encryption keys, check the key. Transcripts are encrypted under it and normally come back as usual. When the key is disabled, revoked, or unreachable, the affected pages return 503 in place of content, and those messages are never labeled `not_captured`. Listing and metadata retrieval keep working.

**Requests return 429 Too Many Requests.** Local session calls draw on the shared Compliance API rate limit alone. The second request budget that governs remote (cloud) session endpoints is not involved.

**A session that just started is absent.** New sessions and messages show up after a short processing delay, typically within minutes. Early absence does not prove that capture failed, so query again later.

**The list cannot be limited to one user.** It has no user or organization filter, unlike the remote list. It returns metadata, without transcripts, for every linked organization your key can read.